Summarizing text and categorizing information were what monday.com's early AI features helped users do, yet those features failed to create sustained usage patterns. That assessment comes from monday.com's VP of Product, AI Works Platform, Orly Stern Izhaki, quoted by claude.com in August 2026. Because the automations sat on top of existing workflows, neither embedded in them nor altering the product's fundamental value proposition, Izhaki called them "AI dust."